For a coding-practice site, a solo developer has been starting a container by hand every time the agent needs to run a student's exercise, and leftovers from one run sometimes break the next. A cloud environment in Claude Managed Agents (beta) replaces that routine.

Every session gets its own fresh, isolated Linux container on Anthropic-managed infrastructure. Common languages, databases, and utilities are already installed in it. Two choices stay with the developer: the network rules set on the environment, and any extra packages to install, such as a library the exercises depend on. There is nothing to host or operate, and Anthropic manages the sandbox's lifecycle. With one session per exercise, each run begins in a new container.